# Reference: mouse controls for menus and lists, by Claude Code version

Fullscreen rendering (a research preview of the Claude Code CLI) lets the mouse operate menus, lists, and collapsed output. Several of these controls need a minimum version.

| Control | Minimum version |
| :- | :- |
| Click to expand a `!` shell command's output, either an older truncated result or the live progress row while it runs | v2.1.257 |
| Click a value in the `/config` panel to change it; scroll the settings list with the wheel | v2.1.271 |
| Wheel-scroll a select or multi-select menu holding more options than it displays, with the pointer over the options | v2.1.280 |
| Scrollbar beside an overflowing list in panels such as `/skills`, `/mcp`, and `/plugin`'s Installed list, shown while the pointer is over the list; click the track to jump or drag the thumb | v2.1.281 |
| Scrollbar `↑` and `↓` arrows, where the bar has them: click for one row, hold to keep scrolling | v2.1.286 |
| Click a `↑ N more` or `↓ N more` row to jump to that end of the list without picking anything | v2.1.286 |

Menu clicks work as follows. In a select menu such as `/model` or a permission prompt, clicking an option chooses it; when the click fails to register as a choice, click again or fall back to the keyboard. In a multi-select menu, each click toggles an option, the submit button confirms the set, and clicking a free-text row lets you type an answer.

Collapsed tool results expand, together with their tool call, on a click and collapse on the next one, provided there is more to show. A dim `Message from @<sender>` line from a teammate or another agent in the session expands the same way.